# How to control automatic compaction in Claude Code

Claude Code compacts a conversation automatically when its context approaches a size called the auto-compact window. You can move that threshold or switch the behavior off.

**1. Set a general window.** Add `autoCompactWindow` to any settings file. The value is a token count of `100000` or more, and Claude Code caps it at the context window of your model. If you leave the key out, Claude Code chooses a window tuned for the model you use.

```json
{
  "autoCompactWindow": 500000
}
```

**2. Set a window for one model.** Run the `/autocompact` command, which stores a window for the current model under `modelSettings`. For that model, the stored value takes precedence over an `autoCompactWindow` key in the same file. In a terminal session you can instead open `/config` and pick a size in the **Auto-compact window** row, which saves to `modelSettings` too. That row needs Claude Code v2.1.334 or later.

**3. Turn automatic compaction off.** The Boolean `autoCompactEnabled` defaults to `true` and is accepted in user, project, local and managed settings. Set it to `false` to stop Claude Code from compacting automatically:

```json
{
  "autoCompactEnabled": false
}
```

The same switch appears in `/config` under the label **Auto-compact**. Toggling it there writes `autoCompactEnabled` to your user settings, `~/.claude/settings.json`.

**4. Compact by hand when needed.** The `/compact` command continues to work after auto-compact is disabled. Idle compaction does not: disabling auto-compact turns it off as well.